Access tokens expire, and Claude Managed Agents (beta) renews them for OAuth credentials of type `mcp_oauth` while it periodically re-resolves what a vault holds. Renewal does not always succeed. A bad refresh token, or an error from the OAuth server that cannot be recovered from, leaves the credential unrefreshed. A developer who wants to hear about that outcome subscribes to the vault and credential webhooks, where the failure arrives as the `vault_credential.refresh_failed` event.